**Q: I returned a deny reason with angle brackets and line breaks from my Anthropic Sandbox Runtime ask callback, and it came out altered. What are the rules?**

A: The `reason` in `{ allow: false, reason }` is sanitized before storage. Each run of control characters (line breaks and tabs included) or invisible ones (zero-width characters, bidi controls) becomes one space. `<` and `>` are removed, so `re-run with <host> listed` is stored as `re-run with host listed`. The ends are trimmed, and the result is cut to 500 characters, counted as UTF-16 code units the way `String.prototype.length` counts them. If nothing is left, the Anthropic Sandbox Runtime falls back to `user denied`. Write the reason as one line of plain text.